Can webhook notifications replace polling for a platform that serves customers with Enterprise Frontier Safeguards (EFS)? They cannot. Status change events let the platform check a customer's approval sooner, yet some changes produce no event. The dependable method is a recurring job that goes through all customers, retrieves each one's user profile, and reads the approval state there. The field that the job reads is `programs.efs`, written `Programs.Efs` in the C# and Go SDKs.